**`client.beta.sessions.events.stream()` and its per-language names**

`client.beta.sessions.events.stream()` streams a session's events in Claude Managed Agents (beta). The HTTP form is `GET /v1/sessions/{session_id}/events/stream`, and the CLI form is `ant beta:sessions:events stream`. Several SDKs name the method differently: `client.beta.sessions.events.stream_events()` in Ruby, `client.Beta.Sessions.Events.StreamEvents()` in Go, `client.Beta.Sessions.Events.StreamStreaming()` in C#, `client.beta().sessions().events().streamStreaming()` in Java, `$client->beta->sessions->events->streamStream()` in PHP and `client.beta().sessions().events().stream()` in Rust. In Python, with an existing `session`:

```python
with client.beta.sessions.events.stream(session.id) as stream:
    for event in stream:
        print(event.type)
```